Four models in the Claude API's tool use pricing table have a blank where the `any` and `tool` count would be, so only their figure for `tool_choice` `auto` or `none` is given. Two of them need 286 tokens for the automatically included system prompt that enables tool use: Claude Opus 5.5 and Claude Sonnet 5.5. The other two need 285 tokens, the smallest number in the table, and they are Claude Opus 5.6 and Claude Sonnet 5.6. All counts assume that the request provides a tool.